**It's called `subject_prefix`, so does it match anything starting with my string?**

*Setting up an `org:admin` federation rule in Claude's Workload Identity Federation for GitHub Actions, and I don't want to open it too wide.*

Despite the name, `subject_prefix` is an exact match unless the value ends in `*`. For an `org:admin` rule, that exactness is what you want: one workload identity, pinned to a protected branch.

```text
repo:my-org/my-repo:ref:refs/heads/main
```

Adding a trailing wildcard changes the risk considerably. `repo:my-org/my-repo:*` also matches `pull_request` runs, and that includes runs triggered from forks. Under such a rule, anyone able to open a pull request against the repository can mint an `org:admin` token, which grants access to the whole organization.